**Q: I assumed a NetworkPolicy is in force the instant a pod starts. Do my Claude Code self-hosted runners need any wait before they run behind the Agent Proxy?**

They do, because some network plugins apply a policy shortly after a pod starts. With the self-hosted Agent Proxy (public beta), add an init container that waits until outside addresses are blocked and the proxy answers, three passes in a row:

```yaml
spec:
  initContainers:
    - name: wait-for-egress-rule
      image: <your-registry>/claude-runner:latest
      command:
        - timeout
        - "60"
        - bash
        - -c
        - |
          connects() { timeout 2 bash -c 'exec 3<>"/dev/tcp/$0/$1"' "$1" "$2" 2>/dev/null; }
          passes=0
          until [ "$passes" -ge 3 ]; do
            if ! connects "${KUBERNETES_SERVICE_HOST:?}" "${KUBERNETES_SERVICE_PORT:?}" &&
              ! connects 1.1.1.1 443 && ! connects 169.254.169.254 80 &&
              connects <proxy-host> 8443
            then passes=$((passes + 1)); else passes=0; fi
            sleep 1
          done
      securityContext:
        allowPrivilegeEscalation: false
        capabilities:
          drop: ["ALL"]
```

A failed pass resets the count to zero. If the wait takes more than 60 seconds, the init container fails and the runner doesn't start.